**`claude --continue` and `claude --resume`**

In the Claude Code CLI, `claude --continue` reopens the most recent session in the current directory. `claude --resume`, when given no argument, opens the session picker, where you select a session yourself. A session is a saved conversation tied to a project directory.

```bash
claude --continue   # most recent session in the current directory
claude --resume     # session picker
```